**What the Console's Rotate token button does to running pods**

The **Rotate token** control on an MCP tunnel's detail page in the Claude Console ends the validity of the current tunnel token immediately. For a tunnel deployed with Anthropic's Helm chart without programmatic access, that opens a risky interval lasting until the `mcp-tunnel-token` Secret is updated and the rollout completes. A pod restarted in that interval by eviction, node drain or OOM comes up with the old token and cannot reconnect. Update the Secret promptly. Stricter availability requirements point to programmatic access, where the chart rotates atomically. MCP tunnels on Claude Platform are a research preview.